**Is every Claude Tag Bundle editable through the API?**

*We're moving all our repository grants into a pipeline and I'd love to tell the admins they never need to open the web UI again. Safe to promise?*

Don't promise that. Some Claude Tag Bundles can't be changed through the Claude Tag API, and the place to edit those is claude.ai. A Bundle is what gives Claude access to GitHub repositories wherever you attach it in Slack, and the API for managing it is in beta for Claude Enterprise organizations only.

Split your plan into two paths. Let the pipeline update the write access and read-only lists of Bundles that the API can change, and have an admin make the edits in claude.ai for the Bundles that it can't.